In-app connector submission lets people submit connectors to the Claude connector directory from inside Claude. Anthropic announced it on June 8, 2026, in the Claude changelog entry "See how your connector performs across Claude." That entry also introduced a public beta dashboard that shows how published connectors perform across Claude products, covering adoption, errors and latency.